Yoni Assia, etoro's CEO, acknowledged a weakness in Claude as etoro uses it: Claude is "sometimes confidently wrong about our own conventions." etoro's team had chosen Claude Opus 4.6 and Claude Opus 4.8, working through Claude Code, to write most of its new mobile app. According to Anthropic's case study on etoro, tests, code review, and staged rollouts catch those slips before they ship.